When a Claude API request reads a large document from the prompt cache, those cache-read tokens add nothing to the usage measured for growth. Writing that document to the cache does add to it, as does any uncached input such as a new user question. This counting rule matches cache-aware ITPM, the input tokens per minute rate limit that skips cache reads. It governs the ramp limit, which restricts how quickly an organization's token usage on a model rises.